Staff at a publishing house have asked their IT manager a direct question: once usage data starts flowing to the company's monitoring system, what will it show about their chats?

For Claude Desktop on third-party (3P), the telemetry export to the company's OpenTelemetry collector includes session metadata by default: event names, durations, token counts, result counts, and errors. It identifies the signed-in user. By default it leaves out message content, and it carries nothing about incognito chats. In Claude Desktop 20.12914.0 or later, it also carries a project ID.

Her answer needs two exceptions. Even with content capture (`otlpContentCapture`) off, two kinds of records can hold text from the user. Skill scan records, sent if skill scanning is turned on, have summaries that can quote the skill or plugin. Ratings of replies, available in Claude Desktop 20.3155.0 or later, include the comment the user typed.